Wen is a junior developer writing two automations by hand in Anthropic's email-agent demo: one reacts when a label is added to a message, and the other sends a morning digest. She is unsure what belongs on the first line of each file.

The demo's listener-creator skill says listener files (TypeScript files that handle email events) always import their types from `"../types"`. The standard import, which also applies to the labeled event, brings in three types:

```typescript
import type { ListenerConfig, Email, ListenerContext } from "../types";
```

Scheduled listeners, which run at a set time, leave out `Email` and import two:

```typescript
import type { ListenerConfig, ListenerContext } from "../types";
```

Wen's label listener therefore uses the three-type line, and her morning digest uses the shorter one with only `ListenerConfig` and `ListenerContext`.